# What a Linked billing spend cap measures

In Linked billing, a beta feature of Claude Platform OAuth, a customer's Claude organization pays for the Claude API requests that a linked app bills to it. The customer can bound this with a spend cap, an amount in US dollars per month for that one app. The approval page calls it a monthly spend limit, a label close to that of a different setting. The organization's **Monthly spend limit**, set under Spend limits, covers everything the organization uses, and an app's cap is allowed to be higher than it.

Two properties keep the cap from matching the bill exactly.

**The meter runs at list prices.** Token costs and web search fees count toward the cap before any negotiated discount. An organization with a discount can therefore reach a $500 cap while its bill for that usage is still below $500.

**Enforcement lets work finish.** The request that carries the total across the cap is served, and so are requests already in progress. An app that sends one request at a time overshoots by little, while one with many concurrent requests can overshoot by more. A customer who needs spending to stay under a given figure should set the cap below it.

The Console takes caps in whole dollars. The floor is $0 USD, which refuses all requests, and once the app is live there is no practical ceiling on the amount. For any cap other than $0, Anthropic emails the customer's Admin and Billing members twice: at 80 percent and at the cap. On a $500 cap those points are $400 and $500 of list-price usage.